# Test plan: checking a restricted administrator role on Claude Platform on AWS

Claude Platform on AWS authorizes each API route through an IAM action in the `aws-external-anthropic` namespace. The role under test already has a broad `Allow` on the namespace, plus this statement, whose author meant to stop removals and Files API calls:

```json
{
  "Effect": "Deny",
  "Action": ["aws-external-anthropic:Delete*", "aws-external-anthropic:*File"],
  "Resource": "*"
}
```

| Request | Action | Matched by the deny? |
| --- | --- | --- |
| `POST /v1/organizations/workspaces` | `CreateWorkspace` | No |
| `GET /v1/organizations/workspaces` | `ListWorkspaces` | No |
| `GET /v1/organizations/workspaces/{id}` | `GetWorkspace` | No |
| `POST /v1/organizations/workspaces/{id}` | `UpdateWorkspace` | No |
| `POST /v1/organizations/workspaces/{id}/archive` | `ArchiveWorkspace` | No |
| `GET /v1/files` | `ListFiles` | No |
| `GET /v1/user_profiles/{id}` | `GetUserProfile` | Yes |

**Reading the archive row.** A workspace can be archived but never hard deleted, and `Delete*` does not cover `ArchiveWorkspace`. Freezing workspace writes requires denying `CreateWorkspace`, `UpdateWorkspace`, and `ArchiveWorkspace`.

**Reading the last two rows.** `ListFiles` slips past `*File` because it ends in "files". IAM ignores case when it matches actions, so the "file" at the end of "Profile" pulls in `CreateUserProfile`, `GetUserProfile`, `UpdateUserProfile`, and `DeleteUserProfile`. Replace the pattern with `CreateFile`, `GetFile`, `ListFiles`, and `DeleteFile`.

**Scope variant.** Repeat the run with the `Allow` narrowed to a workspace ARN (`arn:aws:aws-external-anthropic:{region}:{account-id}:workspace/{workspace-id}`). That statement no longer grants `ListWorkspaces` or any user profile action. Those actions are account-scoped and need `Resource: "*"`.